A solo founder building an invoicing app is nervous about a security tool changing his code while he isn't looking. He wants to know who decides what gets fixed. With the Claude Security plugin for Claude Code, he does. Anthropic's changelog entry of Nov 24, 2026, which announced findings triage, attack surface analysis and pull request review in beta, states: "You review and apply any suggested patch or fix yourself." When the plugin suggests a patch, it falls to him to read it and then apply it. For his planning, that means setting aside his own time for review after a run, since a suggested fix reaches his code when he applies it.